**After an agent scaffolds an MCP server**

Scaffolding by a coding agent is not the end of building a Model Context Protocol (MCP) server. The developer first refines the tool descriptions and error handling, then tests and ships. Trying out tools, resources and prompts interactively is the job of MCP Inspector. Connecting the server to an MCP client takes either local or remote configuration. Making the server discoverable is done by publishing it to the MCP Registry.